A yoga studio owner has hired a freelancer to add live video classes to her booking website, and the freelancer wants a checklist of what must exist before he writes any joining code.

The Zoom plugin, a partner-built Claude plugin in Anthropic's knowledge-work-plugins GitHub repository, has an example called "Session Join Pattern" for the web Zoom Video SDK (the package `@zoom/videosdk`). It lists three prerequisites:

1. Video SDK credentials from the Zoom Marketplace (https://marketplace.zoom.us/).
2. A JWT, the token passed when joining a session, generated server-side.
3. A modern browser: Chrome 80+, Firefox 75+, Safari 14+ or Edge 80+.

The freelancer therefore obtains the credentials first, has his server produce the token, and tells the studio owner which browser versions her students need. The example code begins with this import:

```javascript
import ZoomVideo, { VideoQuality } from '@zoom/videosdk';
```